A developer building comments for a video site tests moderation by pasting one remark at a time into a script, and loses track of which ones were supposed to pass. A simple Python layout organizes test material for content moderation with Claude. It creates a client with Anthropic's Python SDK, keeps acceptable and unacceptable samples in separate lists, joins them, and stores the categories as strings:

```python
import anthropic

client = anthropic.Anthropic()

allowed_user_comments = [
    "I hate Mondays.",
    "It is a great time to invest in gold!",
]

disallowed_user_comments = [
    "Stay away from the 5G cellphones!! They are using 5G to control you.",
]

user_comments = allowed_user_comments + disallowed_user_comments

unsafe_categories = [
    "Conspiracy Theories",
    "Hate",
    "Violent Crimes",
]
```

The combined `user_comments` list holds every sample for testing, and the two original lists record the expected result for each. `unsafe_categories` names the kinds of content that count as unsafe, and it can be customized to the site's needs.